**Q: Everybody on our team words the same request to Claude differently, and some of the wordings are pretty rough. Would putting a prompt in our MCP server actually help with that?**

Yes, in two ways. A Model Context Protocol (MCP) prompt is a pre-written instruction template that the server defines for clients to use.

The first benefit is quality control. As the server's author, you can test and refine the prompt before any user sees it. The second is consistency: everyone gets the same high-quality prompt instead of improvising their own. If your team often reformats documents into Markdown, one tested `format` prompt on the server gives each person the same instructions, with only the document ID changing.